Filters in Claude's Usage and Cost Analytics API (beta) match nothing in two easily missed cases. A misspelled model name returns no error. A dimension that doesn't apply to the organization, such as `api_key_id` outside Claude Console or `slack_channel_id` outside Claude Enterprise, is `null` on every row, and its filter matches nothing. Several dimensions return an error instead of `null`: `rbac_group_id`, `organization_id`, `claude_project_id`, project tags, and chat and session tags.